An internal dashboard at a regional airline should show how Claude is arranged across Slack, and its developer wants Terraform to read that state without managing anything.

Data sources do this job. The `anthropics/anthropic` provider has eight for Claude Tag, a beta limited to Claude Enterprise organizations. A Bundle target is what attaches a Bundle to a channel or workspace.

| Data source | Reads |
| --- | --- |
| `anthropic_beta_claude_tag_slack_channel` | One channel |
| `anthropic_beta_claude_tag_slack_channels` | Channels set up in a workspace |
| `anthropic_beta_claude_tag_slack_workspace` | One workspace |
| `anthropic_beta_claude_tag_slack_workspaces` | Your workspaces that are set up |
| `anthropic_beta_claude_tag_bundle` | One Bundle |
| `anthropic_beta_claude_tag_bundles` | The organization's Bundles |
| `anthropic_beta_claude_tag_bundle_target` | One Bundle target |
| `anthropic_beta_claude_tag_bundle_targets` | A Bundle's targets |

The four plural names suit the dashboard's overview, and the four singular names suit a detail view of one item.